**Q: I saw Goodnotes in the Claude marketplace. What is it supposed to do?**

Goodnotes has a listing in the Claude marketplace under the tagline "Turn AI insights into documents." According to that listing, Goodnotes instantly converts AI conversations into editable Goodnotes files. The emphasis is on the word editable: what comes out of the chat is described as a Goodnotes file that you can keep working on, rather than content that stays in the conversation. The listing carries an "Add to Claude" link, and it covers three kinds of output, namely vector graphics from SVG code, diagrams from Mermaid syntax, and rich text documents from markdown.